# Style guide entry: writing a log tool that code will call

**Applies to:** custom tools that `claude-opus-5-6` invokes through programmatic tool calling on the Claude API. In that mode the model's code runs in a code execution container (`code_execution_20260120` or later), pauses at each tool call, and waits for the application's `tool_result`.

**Guideline 1: answer well inside the window.** The wait lasts about 4 minutes. A later reply is too late: the pending call raises `TimeoutError` in the running code, with a message that reports "no response after 270s". The model reads it in `stderr` and typically tries the call again.

**Guideline 2: give the tool its own timeout.** Implement a time limit in the tool's execution, so that the application controls when a slow fetch ends.

**Guideline 3: consider smaller units of work.** An operation that runs long is a candidate for division into chunks. A `fetch_logs` tool that takes one `server_id` per call is an example of a small unit.

**Guideline 4: plain text is a usable result.** The model's code can do the narrowing, as in the data filtering pattern:

```python
server_id = "srv-01"
log_text = await fetch_logs({"server_id": server_id})
errors = [line for line in log_text.splitlines() if "ERROR" in line]
print(f"Found {len(errors)} errors")
for error in errors[-10:]:  # Only return last 10 errors
    print(error)
```

The script works on the returned string without decoding it. It splits the text into lines, keeps those containing "ERROR", and prints the total with the last 10 entries. The remaining log lines are never printed.